**A build checklist for an app that edits files with Claude**

Start with code that can actually open, save and alter files, because everything else calls on it. Next, add a handler that looks at each command Claude sends and picks the right operation. After that come the validation and security checks. Finish with the logic that pulls tool calls out of Claude's responses and deals with them. In that order, these four pieces make up an implementation of the text editor tool, which the Claude Messages API knows as `str_replace_based_edit_tool`.